**Skills** is a setting in the "Policy" tab of **Organization settings > Plugins & skills**. In a Claude Enterprise organization with the HIPAA configuration, which places local Claude Code and Cowork sessions under Anthropic's Business Associate Agreement (BAA), four features stay off until an Owner turns **Skills** on: skills that ship with Claude Code, skills in a member's Claude account (uploaded by the member or provided by the organization), the organization plugin marketplace, and Claude's suggestions of skills and plugins. The BAA covers none of the four. Claude's suggestions of connectors to add are not available at all.